Someone checking whether a Flutter app built on the Zoom Video SDK has helper support for a virtual background, a whiteboard, subsessions or phone/CRC can find all four named in one reference file. That file is `module-map.md`, in the Video SDK Flutter references of the Zoom plugin, a partner-built Claude plugin in Anthropic's knowledge-work-plugins repository on GitHub. It states that the SDK includes helpers for each of those areas and places them in the group headed "Media and session helpers".